Several copies of Claude Code's self-hosted Agent Proxy can run behind one Kubernetes Service, share one Agent Proxy key, and serve any session, provided they have the same interception CA, listener certificate, proxy settings, secrets file and request hook. The example manifests are written for a single copy, so they need edits in two objects. The Service has to lose its `publishNotReadyAddresses` field, which is `true` for one replica. In the Deployment, the `strategy` type becomes `RollingUpdate` in place of `Recreate`, and the `replicas` field gets a higher number.